A recipe app shows cooking help in a small panel on a phone screen, and its answers come from Claude Opus 5. Someone asks whether yogurt can replace buttermilk and receives several paragraphs. The developer tried turning down the effort setting, expecting shorter text, but the length stayed unpredictable.

That result is consistent with how this model behaves. Although Claude's latest models are generally more concise than previous ones, Claude Opus 5 is an exception: its default user-facing responses can run long, and lowering the effort setting doesn't reliably shorten them.

The control that fits is the prompt. Ask explicitly for conciseness, for instance with an instruction written for this app:

```text
Keep answers concise: two or three sentences that fit on a phone screen.
```

Anthropic's prompting guide for Claude Opus 5 offers its own sample instruction under "Response length and verbosity."